A trivia game for phones lets players use their Claude accounts. In the prototype, the app opens the login, shows a spinner, and asks the game's server every few seconds whether the login has finished. It works in every demo.

The design is unsafe. For signing in with Claude, a Beta Service on Claude Platform, a desktop, mobile, or CLI app that waits for the sign-in's result must not get that result from the developer's back end. Polling the server, as the spinner loop does, is one way of getting it from there. The risk is that someone else could sign in as the player.

The developer should remove the polling loop before release, and check that no other path has the waiting app fetch the result from the back end.